**Profile linked** is the confirmation that Anthropic's Verification Portal displays once an end customer has linked a Claude Platform user profile to their own Anthropic organization. A user profile is the record that separates one end customer's traffic from the rest of a platform's traffic. After the confirmation, the customer stays in the portal and is not redirected to the platform's product. Anthropic also doesn't tell the platform that linking took place, so the platform's own interface should ask the customer to come back when they are done.